Hunting for an edited message is the wrong response when the only difference between two Claude API requests is the model they name. Preserved thinking's prefix check, which looks for changes in the conversation before a replayed thinking block, leaves `model` out of its comparison. The switch instead triggers another test, concerned with whether the current model reads blocks from the model that wrote them. That test is the model check, reported as `model_binding_mismatch`.